**A draft pull request at the end of worktree code work**

A commit, a push and a draft pull request began to follow finished code work in a worktree without a pause to ask, starting with Claude Code 2.1.198 on July 1, 2026. The earlier behavior of stopping with a question was replaced for this case. It applied to background agents that had been launched from `claude agents`.